**Q: Claude connector uploads: PUT or POST? And can my MCP server itself be the endpoint?**

Claude sends a `PUT` unless the upload target sets `method` to `"POST"`. An upload target is the entry that your server returns for a file under the experimental `io.modelcontextprotocol/files` extension, telling Claude where the bytes go. Set its `fileId` to the `id` of the file from the tool call's arguments.

Your MCP server can take the upload itself. In that case, list `Content-Type: application/octet-stream` in the target's headers so that the server's JSON parser leaves the body alone:

```json
{
  "fileId": "file-1",
  "url": "https://upload.example.com/u/01JD3V7K2M?sig=...",
  "method": "POST",
  "headers": { "Content-Type": "application/octet-stream" },
  "credentials": "omit"
}
```